Hana manages an internal IT helpdesk agent. Her team already runs two checks: one asks whether each ticket actually got resolved, and the other scores the final reply against a rubric. Which should decide whether a redesign worked?

According to the Baseline step in Anthropic's single-agent-loop-kit, an existing end-to-end task-completion eval, one that asks whether the request actually got done, is used as the main metric. A rubric on the final answer is used as well, as a good starting point for answer quality.

Claude is not meant to make the pick silently. When an end-to-end eval is found, the skill has Claude ask the person which eval is the main metric and settle that before any money is spent. Hana would be asked, and her answer would be fixed before any paid runs begin.